Three services at a comic-book publisher launch the same continuity-checking agent, and each one hard-codes the agent's setup. After last month's tweak, nobody could say which service was running the old setup and which the new.

The Agents API addresses this. It is the part of the Claude API that defines reusable, versioned agent configurations for Claude Managed Agents. Reuse means the continuity checker is defined in one place rather than three, and versioning gives the team a way to tell one revision of the configuration from another.

```http
POST /v1/agents
GET /v1/agents
```

Both endpoints are served from `https://api.anthropic.com`. The Agents API handles the definition, while running the agent in a managed cloud sandbox is the job of the Sessions API (`POST /v1/sessions`). Both are beta APIs, and beta features are accessed with beta headers.